A book publisher's engineering manager has a whiteboard with two columns, "written" and "live," for the instruction packages behind the company's Claude tools. Nothing happens between the columns, and nothing happens after the second one.

The packages are Agent Skills, and their enterprise lifecycle has six steps, in this order:

1. **Plan:** find workflows that are candidates for Skills and map them to roles.
2. **Create and review:** author the Skill, then require a security review and an evaluation suite.
3. **Test:** evaluate it alone and alongside existing Skills.
4. **Deploy:** upload it through the Skills API and document it in the internal registry.
5. **Monitor:** track usage, collect feedback and rerun evaluations periodically.
6. **Iterate or deprecate:** update it, or retire it.

The manager redraws the board with six columns, and a new royalty-statement Skill starts in the first.